When budgeting for a gateway that developers sign in to from Claude Code, an organization counts inference and hosting only. Inference is paid through the commitment the organization already has, and hosting is the compute the service runs on. No line item is needed for licensing or for seats, since the Claude apps gateway is included in the `claude` binary and is not licensed separately.